**Q: `d%` does nothing for me in Claude Code vim mode. Unsupported?**

It's supported, but it depends on your version: `d%`, `c%` and `y%` need Claude Code v2.1.301 or later. In NORMAL mode, `%` is the motion that jumps to the matching `()`, `[]` or `{}` bracket, and if the cursor isn't on a bracket it starts from the next one on the current line. Paired with an operator, it deletes (`d%`), changes (`c%`) or yanks (`y%`) the text from your cursor through the bracket where `%` lands.

A related trio works backward along the line. `d0`, `c0` and `y0` delete, change or yank everything between the cursor and the start of the line.